**I figure the tax numbers built into the tax-season-organizer skill in Anthropic's Small Business plugin will work for any year I ask about. Right?**

No. Every rate, bracket, wage base and due date in the skill's `calculation-assumptions.md` file is a 2025 tax-year figure. As the file puts it, "The math does not go stale; the numbers do." When an owner asks about a year other than 2025, the skill tells Claude neither to quietly reuse the 2025 figures nor to invent replacements. Claude is instead supposed to say in the output that the figures it used are from 2025, and to ask the owner either to supply current numbers or to treat the result as a rough shape for the accountant to fill in with real figures.